**Choosing how hard Claude Opus 4.7 works on desktop tasks**

A property management company runs two desktop automations on Claude Opus 4.7. One sets up new leases a few times a day. The other copies thousands of meter readings overnight, where volume and cost dominate. The developer has both on identical settings and wonders whether they should differ.

Claude Opus 4.7 supports computer use only through the `computer_20251124` tool version, which requires a beta header. For that tool on that model, internal benchmarking suggests two values of the `effort` setting. `high` is the suggested default. `low` is suggested for workloads that are high-throughput or cost-sensitive.

The lease workflow has no special volume or cost pressure, so it stays on `high`. The overnight copying job fits the second description and is the candidate for `low`. This guidance is specific to Claude Opus 4.7; Claude Sonnet 4.6 and Claude Opus 4.6 have a different suggested default, `medium`.